**Our biggest account says it will walk over pricing. Am I right that the Tactician plugin's skill is meant for that kind of thing?**

Yes. The skill is `what-if-the-tactician-built-this`, the one skill included in the What If the Tactician Built This plugin by Lex from SigmaStudioz on the Claude marketplace. Its description names situations in which to load it, and a major customer threatening to leave over price is one of them. A renewal ultimatum is another situation that the description names. Both examples appear alongside the skill's general stated use, which is negotiation strategy when a counterparty can respond and a deadline constrains the next move.